**Q: `detect_outliers_mad` in `qc_core.py` removes the outlier cells for me, correct?**

It doesn't; it returns a boolean mask. In the single-cell-rna-qc skill of Anthropic's Bio-Research plugin, `qc_core.py` has two mask-producing functions: `detect_outliers_mad(adata, metric, n_mads, verbose=True)` for outlier detection based on MAD (median absolute deviation), and `apply_hard_threshold(adata, metric, threshold, operator='>', verbose=True)` for hard cutoffs. Applying a mask to drop cells is the job of `filter_cells`. The metrics themselves come from `calculate_qc_metrics(adata, mt_pattern, ribo_pattern, hb_pattern, inplace=True)`, which calculates quality control metrics and annotates the AnnData object `adata`.